Delivery Hero began centralizing its engineering around 2021, after years in which its local brands, many of them independent startups before acquisition, made technical decisions with near-total autonomy. According to the Claude customer case study on the company, this left every team with different build systems, different infrastructure setups and deeply held preferences about both. Rodrigue Schäfer, Vice President of Platform at Delivery Hero, said: "Convincing everybody that a global developer platform might be a good idea took around a year and a half."